By default, Terraform will not destroy or replace a Claude skill managed with the Anthropic Terraform provider, because both operations delete the skill. Getting past the refusal takes two steps in order: switch the protection off and apply that change, and only then destroy or replace. The switch is a Boolean on the `anthropic_skill` resource that defaults to `true` and must be set to `false`, and it is called `deletion_protection`.